**Other API tools don't follow Claude Code's request destination**

If a team's members use Claude Code alongside other tools that call the API, setting a destination for API requests through per-group server-managed settings covers only their Claude Code traffic. The remaining tools fall outside that setting. This limit applies whenever the destination is defined in a group configuration, the Enterprise plan feature, not yet offered with HIPAA enabled, that is managed on claude.ai under **Organization settings > Claude Code > Managed settings**.